**Configuration warnings in Claude Code: advisory versus consequential**

Claude Code's configuration warnings differ in what they cost you. Some report that a limit was passed while everything still loads. Others report that something you configured was left out of the session.

The subagent warning is of the first kind. `Agent descriptions are over the 15.0k-token limit`, shortened to `agent descriptions are too long`, appears when the descriptions of your subagents add up to more than an estimated 15,000 tokens. Built-in subagents are excluded from the total, and every other agent contributes its name together with its `description` frontmatter. No agent is dropped: Claude Code loads all of them.

The notice `Instruction file not loaded` is of the second kind. It appears in the conversation view of an interactive session, gives a reason in parentheses, and lists the file on a `path:` line. The memory file, a file of instructions for Claude, exists, but a read restriction stopped it from loading. Where that restriction is deliberate, nothing needs fixing, and the session proceeds without those instructions. The same lines can show up in the middle of a turn, when Claude works with files in a subdirectory whose own memory file can't be loaded. Should more files be withheld than the lines list, a closing line such as `and 3 more instruction files not loaded` gives the remainder.

A notification like `Stop hook needs quotes around a path with a space (check.py)` also reports a real loss, since the named script never ran. It concerns an `asyncRewake` hook in shell form whose `command` has an interpreter such as `python3` followed by an unquoted path placeholder that resolves to a path with a space. The leading word is the hook's event name.